**Q: Is there a way to delete just the old tool outputs from a running Claude conversation and keep going?**

Yes, the Claude Platform feature for this is context editing. It removes old `tool_result` blocks, the entries holding your tools' output, from the conversation history after they have served their purpose. The conversation carries on, with no restart needed.

It fits long conversations in which early results are no longer relevant. Picture a trip-planning agent that pulled flight listings at the beginning and is now arranging restaurants many turns later. Those listings still consume context even though the flight has been chosen, and context editing lets you trim them. It targets results in the history; for tool definitions loaded upfront, tool search is the matching approach.